A veterinary clinic's intake assistant keeps its settings in a spreadsheet, and Tomasz Nowak has been handed a column of strings with no labels. He needs to work out which entries switch on experimental Claude API features and which are something else.

The shape of the string is a good first clue. Beta features on the Claude API are enabled by name, sent in the `anthropic-beta` header or through the SDK's `betas` parameter, and those names typically follow the pattern `feature-name-YYYY-MM-DD`: a hyphenated feature name followed by a date. The context editing beta, `context-management-2025-06-27`, is one example:

```http
anthropic-beta: context-management-2025-06-27
```

The pattern is typical rather than guaranteed, so Tomasz checks each candidate against that feature's documentation, which states the exact name to send. Betas are experimental and may be deprecated or removed.